A study of active users leaves out everyone who churned, and a study of successful companies leaves out the ones that failed. In both cases the dataset holds only what lasted long enough to appear in it, a distortion known as survivorship bias. The statistical-analysis skill, found in the Data Analyst plugin of the anthropics/knowledge-work-plugins repository, directs Claude to ask every time who is absent from the data and whether adding them would alter the conclusion.